A marketing coordinator writes to IT with three questions at once. Can she pull a brochure out of a connected service through Claude? Can she push the edited version back? And can she ask for a connector that nobody has set up yet?

The support engineer answers from one call to the Compliance API, `GET /v1/compliance/organizations/{organization_id}/settings`, which lists the settings in force for the organization. Each question has its own Boolean. `connector_file_downloads_enabled` reports whether members can get files from connectors. `connector_file_uploads_enabled` covers the other direction, whether members can send files to connectors. `connector_requests_enabled`, the admin setting "Let members request connectors", reports whether members can ask for connectors that the organization does not have.

He reads the download and upload values separately, since each is its own setting. Limits from the coordinator's role are not reflected in any of the three.